**How to recover from a "bound to a different conversation" 400**

The Claude API's history-editing check rejects a request when a `thinking` block is replayed after the system prompt, tool list, or an earlier message was altered. On models such as Claude Opus 5.6 and Claude Sonnet 5.6 the check applies to all accounts. The error text includes "The block is bound to a different conversation." Two recovery routes exist.

*Route 1: strip the blocks yourself.*

1. Read the `messages.N.content.M` path at the start of the error to find the offending block.
2. Look through the history for `role: "system"` messages or for two consecutive messages with the same role. If either is present, remove every thinking block in the history.
3. Otherwise, remove the named block and all thinking blocks that come after it.
4. Retry once.

*Route 2: ask the API to drop them.* Resend the request with the beta `thinking-binding-controls-2026-08-01` in the `anthropic-beta` header and this setting:

```
anthropic-beta: thinking-binding-controls-2026-08-01
thinking.block_binding.prefix_mismatch_behavior: "drop_block"
```

The header is required. A request that carries `thinking.block_binding` without it gets a different 400, one that ends with `block_binding: Extra inputs are not permitted`. Check the platform too: the beta works on the Claude API, Claude Platform on AWS, Bedrock and Vertex, while Foundry support is unconfirmed.

*After either route:* both options rescue the current request, but neither removes the cause. Find the part of your harness (the code that assembles each request) that rewrites the system prompt, changes the tools, or modifies past messages, and change it so the history is no longer edited.